A self-employed piano teacher keeps her accounts in a notebook and has no accounting software to link during setup. The smb-onboard skill in Anthropic's Small Business plugin tells Claude to ask about the tool category, such as bookkeeping, and connect whatever the owner names. When the owner has nothing in that category, Claude is to say what the zero-connector path gives them, meaning what works with no tool connected, and to name the category rather than a product.

The skill's sample phrasing is "once you have a bookkeeping tool connected, this gets deeper." It gives the reason plainly: an owner without a bookkeeping tool who is told to get a specific one hears an ad. The plugin's README adds that every skill still works from a CSV export, a pasted email, an uploaded PDF or plain conversation.